**Checking whether Claude Code can reach the API**

Someone unsure whether Claude Code is able to reach the API can get one of three answers from a single command: an HTTP status, the error that occurred, or an explanation of why the connection wasn't tested. These results appear in the API connectivity section that version 2.1.331 added on November 23, 2026. The command that prints this section is `claude doctor`.